The text density guidelines of the Pitch Agent's pitch-deck skill, in Anthropic's anthropics/financial-services repository, limit how much text a slide box holds. A content box has a maximum of 6-7 bullets, adjusted based on space, and each bullet point has a maximum of 2 lines. Parenthetical examples go on the same line or indented below. Line breaks should be adjusted to avoid orphan words, which are single words left on a new line.